Employee records, attendance, leave, timesheets and HR-related information can all be managed by an AI assistant through one connector on the Claude Marketplace, according to that connector's own listing. A request about an employee's leave or about a timesheet therefore falls within its stated scope. The connector in question is the Zoho People MCP connector, also named the Zoho People MCP Server, which accepts this kind of work in natural language.